**A `403` that withholds its reason**

No explanation comes back when the Claude API finds that no connection (the record linking a customer's Claude organization to your user profile) lets a request bill the profile it names. You do the diagnosis yourself. Inspect the request first. Then look up whether the customer is linked through the expected app, which reveals whether they never linked through it, linked and were later disconnected, or are `connected` and refused anyway. In linked billing, a beta part of Claude Platform OAuth, this unexplained refusal is 403 `user_profile_billing_not_authorized`.